**Do I have to use Anthropic's memory export prompt word for word? There are things my old assistant knows that I'd rather not carry into Claude. I'd also like my own copy.**

You're free to edit it. The recommended prompt, which you send to your current AI service so it lists what it remembers about you, can be customized to exclude sensitive information before anything is imported into Claude. You could, for example, remove "family" from the personal details it requests, or add a line telling the service to leave a topic out. For your own records, check whether that service can generate files. If it can, ask it to export your memory as a Markdown file and save that copy.